**Prompt caching as the first cost lever**

Prompt caching, the Claude API feature that reuses an already-processed prompt prefix across calls, is the cost lever usually pulled first according to the Claude Cookbook guide "Cost Optimization on the Claude API" (August 9, 2026). Two properties earn it that position. It saves a lot in multi-turn conversations, where the same prefix would otherwise be reprocessed at full input price each turn, and the saving does not come at the expense of output quality. It does require a prefix that stays unchanged.